An auction house's TypeScript importer builds catalogue entries from consignment notes using structured outputs. Three bugs surface on Claude Sonnet 5.6: a truncated object now and then, an estimate landing in the provenance column, and an uncaught exception that halts the import.

Each bug has a matching fix in the code that reads responses.

First, read the JSON from the last `text` block. An earlier block in a Claude Sonnet 5.6 response can hold unfinished JSON.

Second, look up values by key. The fields might not follow the order in the schema, so positional mapping puts data in the wrong column.

Third, catch parse errors. In TypeScript and Python, `client.messages.parse()` can raise a JSON error, and the importer should handle it for that lot and keep going.

All of this follows a stop reason check, since a JSON output is usable only at `end_turn`.